**Q: Our Claude apps gateway won't start after the Claude Code 2.1.281 update. We have entries under `managedMcpServers`. Any idea where to look?**

Check the `envHelper` path of each entry. Claude Code 2.1.281 changed the Claude apps gateway to refuse to start when a `managedMcpServers` entry has an `envHelper` path beginning with either of these prefixes:

```text
\??\
/??/
```

The changelog describes this as a path form that current Claude Desktop refuses to run. Both the backslash spelling and the forward-slash spelling trigger the refusal, so look for each one when going through the entries.